A hard kill, such as Docker's SIGKILL, ends a self-hosted Claude Managed Agents (beta) worker with no teardown at all. Memory edits that had not synced are gone. What you clean up afterward depends on the host. On a long-lived machine, delete the leftover store directory under `/mnt/memory/` before another session attaches that store. A sandbox that handles one session and is then discarded requires nothing further.